**I always assumed Claude forgets everything once I start a new conversation through the API. Isn't carrying lessons over impossible unless I resend the old messages?**

You don't need to resend them if you use Claude's memory tool (`memory_20250818`). It is a file-based system with a client-side implementation: Claude writes what it learns into files under the `/memories` directory. Those files persist when a completely new conversation starts with a fresh `messages` list. Claude can read them and apply a pattern that it learned in an earlier conversation, which is called cross-conversation learning. The Claude Cookbook tutorial "Memory & context management with Claude Sonnet 4.6" (May 22, 2025) demonstrates it: the second session starts with none of the first session's messages, yet Claude finds and reads `/memories/review.md`, which it wrote in the first session.